# Porting an existing request wrapper to Anthropic PHP SDK middleware

Teams often own a callable that decorates outgoing HTTP requests. It can become middleware in the Anthropic PHP SDK, where it will run around every request the client sends to the Claude API. Four steps cover the move.

**1. Pick a shape.** The `middleware` request option accepts a callable taking the request and `$next` (the closure that continues the chain), or an instance of a class implementing `Anthropic\Middleware`. The class form needs this method, with types from `Psr\Http\Message`:

```php
public function handle(RequestInterface $request, \Closure $next): ResponseInterface
{
    return $next($request->withHeader('x-trace-id', bin2hex(random_bytes(8))));
}
```

With that method in a class called `TracingMiddleware`, registration reads:

```php
$client = new Client(requestOptions: ['middleware' => [new TracingMiddleware()]]);
```

**2. Free the third parameter.** On every call the SDK supplies a third argument, the request's `Anthropic\RequestOptions`. A callable whose third parameter is, say, an optional log prefix will receive that object instead, so it must be rewritten.

**3. Read options without changing them.** Declaring `?RequestOptions $options = null` gives access to the client's options merged with those of the call, `fallbackState` among them. All middleware and all retries of the request share this one object, so it is to be treated as read-only.

**4. Audit what the wrapper throws.** Most exceptions travel to the calling code untouched. Two types are treated differently:

| Thrown by the middleware | What the SDK does |
|---|---|
| PSR-18 `ClientExceptionInterface` | Handles it as a connection error, and it surfaces as `APIConnectionException` |
| `Anthropic\Core\Exceptions\RetryableException` | Retries the attempt, then throws it unchanged once no retries remain |

A `catch` block written for the wrapper's PSR-18 exception must therefore look for `APIConnectionException` after the port.